**Interview question: caching for a tool-calling Claude agent**

*Question.* You are building an agent on the Claude Messages API that edits code through many tool calls. How would you use prompt caching, and what could break it?

*Strong answer.* Each step of such an agent typically requires a new API call, and prompt caching enhances performance for multiple tool calls and iterative code changes. It also reduces cost and latency in extended conversations, especially those with long instructions or uploaded documents.

Because the history is multi-turn, I would start with automatic caching, a single top-level field that handles breakpoint management. In the Python SDK:

```python
client = anthropic.Anthropic()

response = client.messages.create(
    model="claude-opus-5-6",
    max_tokens=1024,
    cache_control={"type": "ephemeral"},
    system="You are a coding agent. Make small edits and explain each one.",
    messages=[{"role": "user", "content": "Rename the config loader."}],
)
```

I would switch to explicit breakpoints, meaning `cache_control` on individual content blocks, if different sections of the prompt changed at different frequencies. Those markers must then occupy the same locations on every call.

*Follow-up: the agent changes `tool_choice` on its final step.* That invalidates the cache, and a new entry has to be created. The same follows when images appear in or disappear from the prompt. If caching behaved unexpectedly, I would check those two, plus the thinking configuration and `output_config.effort`, for consistency between calls.

*Follow-up: the agent is ported to Swift.* Swift, like Go, is among the languages that randomize key order during JSON conversion. I would verify that the keys in `tool_use` content blocks keep a stable order, since shuffled keys break caches.